Strong tool calling and integration with existing workloads are the two benefits one engineer cites for using Anthropic's Claude on Vertex AI. The model, whose version is not specified, "excels at tool calling," and the platform integrates with the company's core Google Cloud workloads such as Cloud Run and GKE (Google Kubernetes Engine). "That's the magic," concludes Distinguished Engineer Justin Watts, who describes the arrangement as a win-win on Anthropic's Claude on Google Cloud page.